A Ruby app for a community garden drafts planting reminders with the Claude API. Its initializer hands the client every secret it has. After the move to the Ruby SDK release for API version `2026-10-21`, building the client raises `ArgumentError`.

`Anthropic::Client.new` has four credential arguments: `api_key:`, `auth_token:`, `credentials:`, and `config:`. Two or more now raise, and a `nil` value counts as not passed. Earlier versions raised only for `credentials:` combined with `config:`. Otherwise they sent the key if there was one, or the token if not.

```ruby
# ArgumentError
Anthropic::Client.new(api_key: api_key, auth_token: auth_token)

# Pass the one you want sent
Anthropic::Client.new(api_key: api_key)
```

Keeping `api_key:` preserves the app's old behavior, since the token was being ignored. A single passed credential is used with no fallback to the environment or a profile on disk. The platform clients follow their own rules.